Agent work can continue after the identity that started it has lost its permissions, if that work runs on Claude Models on Google Cloud (Anthropic managed). A session already in progress carries on, and a deployment keeps its scheduled runs. This follows from how Managed Agents, reached here through the platform's beta Google Cloud SDK client, verifies access: only at creation time. Ending the work takes a direct step, namely a lone `user.interrupt` event for a session, or a pause or archive for a deployment.